A solo founder's app handles sign-ins and live-updating data through one hosted backend, and he is tired of pasting table contents into chat so Claude can see them. His dependencies include `@supabase/supabase-js`, which the claude-automation-recommender skill in the Claude Code Setup plugin treats as the sign of a Supabase project. For such projects the skill recommends Supabase MCP, an MCP (Model Context Protocol) server for projects using Supabase as their backend or database.

The skill also lists two other occasions for it: auth plus database needs, as in user management apps, and real-time features, such as live data sync. With Supabase MCP connected, the skill says, Claude can query tables, manage auth and interact with Supabase storage directly, which removes the founder's copying step.